Model pricing is where the Claude API rates for Claude Haiku 5.5 are listed, which makes it the reference to consult for risk detection in self-hosted Claude Managed Agents. Risk detection calls Claude Haiku 5.5 for every session review it performs. The calls go through your server's inference provider, and that provider does the billing.